Windsurf's AI writes a large share of new code at its customers, according to Jeff Wang of Windsurf. Quoted in Anthropic's case study on the AI coding platform, which uses Claude, he said: "In companies that install Windsurf, nearly half of all new committed code is written by our AI." The figure applies to newly committed code and only to companies that have installed the product.